**Paying for Claude's thinking: questions and answers**

*Is hidden thinking free?*
No. Thinking is the reasoning Claude does before it writes an answer, and all of it is billed as output tokens, whether or not you see any of it. A Claude Messages API response whose thinking block contains no text still carries the charge for the reasoning behind it.

*Does asking for a readable summary raise the bill?*
It doesn't. A request sent with `thinking={"type": "adaptive", "display": "summarized"}` returns a summary in each thinking block and costs the same as a request without it. Turn the summary on when users should see the reasoning or when you are debugging a prompt.

*Routine requests cost too much. Which setting reduces that?*
Effort, which governs how readily and how deeply Claude thinks. Lower it when routine requests are too expensive or too slow, and raise it when answers come back shallow. If only one turn is unusually easy or unusually hard, steer thinking from the prompt for that turn.

*Why not switch thinking off entirely?*
Only a few Claude models allow that. On a model that accepts the value, `thinking: {"type": "disabled"}` turns it off, but lowering effort is the better first step.

*What happens to thinking from earlier turns?*
Those blocks remain part of the conversation and count as input on later requests. The feature that frees the context space they take up is thinking block clearing.